Text that is not a URL, or a URL with a non-numeric port, entered as an organization's Cowork OpenTelemetry export endpoint shows up in the Claude Compliance API as `<unparseable-url>`. A cleared endpoint shows up as an empty string, and a bare host and port with no scheme is kept exactly as it was entered. These three forms can occur in both `previous_otlp_endpoint` and `new_otlp_endpoint` of the `org_cowork_otlp_settings_updated` activity.